**Where it applies** is the list on a Claude Tag bundle that decides which Slack channels get the bundle's entries, including domain entries (hostnames Claude may reach with no credential). A domain entry works in a channel only when that list includes the channel itself, its workspace, a channel group that matches it, or **Slack**. Direct messages are a separate case: a bundle added to a channel doesn't apply in DMs, so the request has to come from a channel.